# Worked example: an ultrareview of a pull request you don't trust

Priya maintains a project on `github.com`. Pull request 1234 comes from someone she doesn't know and rewrites a large part of the codebase. Before merging a change this substantial, she wants a deeper pass that can catch issues a local review might miss, which is the purpose of ultrareview in Claude Code. Ultrareview is a research preview; she is signed in with a claude.ai account and has usage credits turned on for paid reviews.

**First attempt.** She checks out the contributor's branch into a new folder and runs `claude ultrareview`, the subcommand that launches the same review as `/code-review ultra`. It asks:

```text
Trust <folder>? [y/N]
```

Answering `y` would trust the folder, and from then on git and Claude Code could run programs named in its git configuration and project settings. She hasn't read this code, so she answers `n`, and the command exits with code 1.

**Second attempt.** She moves to a branch whose code she trusts and names the pull request by number:

```bash
claude ultrareview 1234 --trust-workspace
```

The flag, available from Claude Code v2.1.309, trusts her current folder for this one run.

**Why it works.** Unlike `/code-review`, which runs locally in a session, ultrareview runs in a cloud sandbox. The pull request is cloned there, so the contributor's branch never has to be on her machine, and the folder she trusts holds her own code. The subcommand waits for the remote review to finish and prints the findings to stdout.